**One of my tools calls Claude itself, and another returns screenshots over MCP. How do both fare when a fallback happens?**

Server-side fallback (Claude API beta) covers only the request that carries `fallbacks`. The model calls that your own tool makes don't inherit the field, so the outer request's setting does nothing for them.

The fallback model keeps access to the request's server tools, the MCP connector, and the advisor tool, and it can call all of them. Your screenshots are the catch: images from MCP tools are left out once a fallback model takes over. No error tells you this, so don't count on the fallback model having seen them.